`MAX_IDLE_SECONDS` is an application constant, 1800 in this Python loop, that limits how long to keep going after Claude ends its turn without a tool call. With async tools on the Claude Messages API, a slow call may still be running then. The loop stores the response, waits up to this limit, sends any finished result in a new `user` message, and stops if none arrives. Set it longer than your slowest tool takes.

```python
MAX_IDLE_SECONDS = 1800

if not calls:                                        # no tool_use blocks
    add_response(response.content)                   # your helper: stores the response
    late_results = take_finished(MAX_IDLE_SECONDS)   # your helper: waits, returns final results
    if not late_results:
        return
    add_results(late_results)                        # your helper: adds the user message
    continue
```